**Recognizing a blocked tool call in the commerce-agents reference agents**

When a host built on anthropics/commerce-agents receives a `tool_result` event marked `status: blocked`, a gate has held the call. Gates are the code checks that the reference shopping and merchant agents apply to tool calls, for example the provenance check on cart writes. The refusal is delivered as an ordinary tool result in which the responsible gate is named, and it is kept distinct from the error result that a failure produces. The piece of code behind this outcome sits in `commerce_common/streaming.py` and is called `ToolOutcome.held`.